# Exercise: Sort These Settings for a Claude Message Batch

A team shares one request builder between its live Messages API traffic and a new Message Batches API job, which processes requests asynchronously. For each setting the builder can add, decide whether to keep it in batch requests, then compare with the answers.

1. `speed`
2. `fallbacks`
3. `max_tokens: 0`, used for cache pre-warming
4. The 1-hour cache duration on a long shared context
5. Resumable Messages (beta)
6. `server_timeout_minutes` (beta)
7. `stream: true`
8. The `wait_20261101` tool

## Answers

1. **Remove.** This is Fast mode, which tunes synchronous latency, and that has no role in asynchronous batch processing.
2. **Remove.** Server-side fallback does not apply to batches.
3. **Remove.** A batched request needs `max_tokens` of `1` or more. An ephemeral cache entry written while the batch runs would likely expire before the follow-up request.
4. **Keep.** Processing can last beyond 5 minutes, so the 1-hour duration can raise cache hit rates when requests share context.
5. **Keep.** Most beta features work in batches, and this one lets a later request continue a long response.
6. **Remove.** Batch requests use the default server timeout.
7. **Remove.** Results arrive as a single file.
8. **Remove.** Async tools are unavailable in batch requests. The same applies to `status` on a `tool_result` block.

Every item marked for removal returns a validation error if it is left in. Apart from `max_tokens: 0`, the rejected settings fall into five groups: streaming, Fast mode, server-side fallback, async tools and the beta server timeout.